To block or read structured output from a hook in the Claude Agent SDK for TypeScript, version 0.3.354 directed developers to a `PreToolUse` hook on `StructuredOutput`. The other route lasted one release. In 0.3.353 a `SubagentStop` hook could block the output or find it in `last_assistant_message`, but 0.3.354 took that back, so `SubagentStop` is no longer the hook for this job.